**Code Review: Claude's managed pull request reviewer**

Code Review is a managed service that a Claude organization turns on for a chosen set of GitHub repositories. After it is on, Claude reviews pull requests in those repositories and reports what it finds in three places: inline comments, a summary in the review body, and a check run named **Claude Code Review**.

Two settings are controlled per repository: when reviews run and how thorough they are. An Owner or a Claude Ship admin controls both.

Every finding carries one of three severity markers:

| Marker | Severity | Meaning |
| :- | :- | :- |
| 🔴 | Important | A bug that should be fixed before merging |
| 🟡 | Nit | A minor issue worth fixing |
| 🟣 | Pre-existing | A bug that was in the codebase before this pull request |

Even an Important finding does not make the review a verdict. On its own, a review neither approves nor blocks the pull request. A repository can give the result more weight through a Claude Approvals policy file. Where that file exists, the policy can use a review's result to decide who has to approve, and it can also change which pull requests get an automatic review.

Not every plan includes Code Review. A developer whose plan lacks it can still have Claude review a branch locally, by running the `/code-review` command in a Claude Code session.